Generating a seating plan on a wedding-venue platform's internal server takes about two and a half minutes when Claude requests it. The developer has been scheduling upgrades at night so that a stopping pod doesn't catch a plan in progress, and would prefer a setting.

On Helm, the Claude Enterprise MCP tunnel stack offers `gateway.drainSeconds`. It sets how long a tunnel client that is stopping gives open calls to end. The default of 60 seconds is too short for a 150-second call, so the developer raises it in `values.yaml`:

```yaml
gateway:
  drainSeconds: 180
```

The highest allowed value is 300 seconds, so the setting can't give a call more than five minutes. The line belongs under the `gateway` key that already exists, because Helm silently keeps only the last block of a repeated key. The running install then needs the change applied.